Picture an organization that serves customers through Claude Platform workspaces and is now adding zero data retention (ZDR) for customers on Amazon Bedrock. Its admin accepts the terms with only the AWS account in mind, yet each workspace that lacks 30-day retention gets ZDR as well. To avoid that surprise, the Claude Platform traffic has to be separated before acceptance. The organizations exposed to this side effect are those that have Legacy ZDR.